Rafael is reviewing a junior colleague's code for a Linux Zoom video client. The colleague looks up brightness and color for a pixel at the same position in each block of the frame, and the colors come out wrong. Rafael needs the correct lookup.

In the YUV420-to-RGB conversion in the Zoom plugin's SDK wrappers guide (`anthropics/knowledge-work-plugins`), luma (the Y value) and chroma (the U and V values) use different indexes. For pixel (x, y), the luma index is `y * width + x`, and the chroma index is `(y / 2) * (width / 2) + (x / 2)`:

```cpp
int yIndex = y * width + x;
int uvIndex = (y / 2) * (width / 2) + (x / 2);

int Y = yPlane[yIndex];
int U = uPlane[uvIndex] - 128;
int V = vPlane[uvIndex] - 128;
```

The one chroma index serves both the U plane and the V plane. U and V each have 128 subtracted before conversion, while Y is used as read.